A developer inherited a decades-old pricing program with no tests at all, and his manager wanted it moved to a modern platform. He had no way to tell whether a rewrite would break it. Anthropic's Code Modernization Playbook advises teams in his position to build tests before attempting migration. They should identify the critical modules, then work with domain experts to create test suites using AI assistance; for that expert help, the playbook recommends a professional services partner. It also says Claude Code, an agentic coding tool, can accelerate test creation by analyzing the existing code to understand its expected behaviors and edge cases. Tests come first because comprehensive suites let a team validate that modernized code stays functionally equivalent to the legacy system.